**Q: I just got added to my company's Claude Team plan. If another tool supports logging in with Claude, where do I actually do that?**

On the other app's own site. Users on Claude Team plans can sign in to an app there using their Claude account. The feature, signing in to other apps with Claude, is in beta. If your organization requires single sign-on (SSO), you still log in to Claude through it. The app then receives an ID, when and how you last logged in to Claude, and your name and email address if it asks for them. Your chats, projects, files, and memory aren't shared with it.